**Promptable versus non-promptable: who decides the use**

Promptable and non-promptable offerings on Claude Platform differ mainly in who decides what Claude is used for. In a promptable offering, the decision belongs to end customers, meaning your own customers, because what they have is close to general API access to Claude. In a non-promptable offering, your product makes the decision. It does so by reliably limiting the instructions sent to Claude, the output that comes back, or both.